**When the background summary arrives, do I replace the whole history?**

*In my blocking compaction code I overwrite the history with the returned message. Same thing for the background version on the Claude API?*

No, that would throw away turns the summary never saw. In background compaction (beta), first confirm that the response has `stop_reason` `"compaction"`. Then remove from the front of your history exactly the messages that the compaction request contained, and insert the returned message where they were. Anything appended since you sent the request stays after it.

Say the request carried messages 1 to 5, and messages 6 to 8 were added while it ran. The history after the swap is the compaction block, then 6, 7 and 8.